An agency lead oversees a dozen client apps. Some background applies to the whole team's work, while other notes concern a single client's app. He wonders whether those two kinds of information have separate homes, and whether each can be both read and updated.

For Lovable projects, the Lovable MCP Server, listed as the Lovable connector in the Claude marketplace, has knowledge tools at two levels, workspace and project:

```
get_workspace_knowledge
set_workspace_knowledge
get_project_knowledge
set_project_knowledge
```

Each level comes as a pair, with a `get` tool and a `set` tool. `get_workspace_knowledge` and `set_workspace_knowledge` are the workspace-level pair, the level that corresponds to his team-wide case. `get_project_knowledge` and `set_project_knowledge` are the project-level pair, which corresponds to one client's app. That makes four knowledge tools among the server's 24.